Hiring and onboarding work in the Darwinbox HR platform maps to specific tool names that Claude can use. Candidate-related names are `darwinbox_add_candidate_form`, `darwinbox_add_candidate_tags`, `darwinbox_blacklist_candidates` and `darwinbox_are_shortlist_screen_enabled`. Five assignment tools are `darwinbox_assign_recruiter`, `darwinbox_assign_buddy`, `darwinbox_assign_manager`, `darwinbox_assign_onboarding_spoc` and `darwinbox_assign_verification`, and `darwinbox_activate_employee` completes this group of ten. The Claude marketplace shows them in the tool list of the Darwinbox MCP server.